A ski-rental chain has shops in Colorado, Austria, Hokkaido and Victoria, and its developer wants one Claude model for the sizing assistant, with each deployment on Amazon Bedrock routed to match.

Routing is set by the prefix of the inference profile ID (prefix, period, base model ID). Eight models take all five prefixes, `global`, `us`, `eu`, `jp` and `au`:

- Claude Opus 5.5: `anthropic.claude-opus-5-5`
- Claude Opus 4.8: `anthropic.claude-opus-4-8`
- Claude Opus 4.7: `anthropic.claude-opus-4-7`
- Claude Sonnet 5.5: `anthropic.claude-sonnet-5-5`
- Claude Sonnet 4.6: `anthropic.claude-sonnet-4-6`
- Claude Sonnet 4.5 (deprecated): `anthropic.claude-sonnet-4-5-20250929-v1:0`
- Claude Haiku 5.5: `anthropic.claude-haiku-5-5`
- Claude Haiku 4.5: `anthropic.claude-haiku-4-5-20251001-v1:0`

With Claude Haiku 5.5, the Hokkaido deployment passes `jp.anthropic.claude-haiku-5-5`. Models numbered 4.6 or lower don't support API version `2026-10-21` on Bedrock, the latest Anthropic SDK's default, and can return a 400 error when it is sent.